# Design note: porting a Claude extraction step from TypeScript to Go

## Background

A lead-capture service uses Claude's structured outputs, specifically JSON outputs, which constrain the reply to a schema carried in `output_config.format`. The service is moving from the TypeScript SDK to the Go SDK.

## Current TypeScript behavior

The contact fields live in a Zod schema named `ContactInfoSchema`. The helper `zodOutputFormat`, which comes from `@anthropic-ai/sdk/helpers/zod`, wraps and transforms it, and the call to `client.messages.parse()` includes this option:

```typescript
output_config: { format: zodOutputFormat(ContactInfoSchema) }
```

After `parse()` validates the reply, the service reads `response.parsed_output`, already typed from the schema.

## Options in Go

The closest equivalent is a struct with `json` tags. The Go SDK generates a JSON schema from the struct, transforms it, and unmarshals the reply into the variable whose pointer was supplied. Struct schemas are in beta in Go and go through `client.Beta.Messages.New`. The stable `client.Messages.New` is the other option, and there the schema is passed as raw JSON schema.

## Decision

The team accepts a beta feature in exchange for defining the fields once, as a Go type:

```go
type ContactInfo struct {
	Name  string `json:"name"`
	Email string `json:"email"`
}

var contact ContactInfo
_, err := client.Beta.Messages.New(context.Background(), anthropic.BetaMessageNewParams{
	Model:     anthropic.ModelClaudeOpus5_6,
	MaxTokens: 1024,
	Messages: []anthropic.BetaMessageParam{
		anthropic.NewBetaUserMessage(anthropic.NewBetaTextBlock(
			"Extract the contact: John Smith (john@example.com)",
		)),
	},
	OutputConfig: anthropic.BetaOutputConfigParam{
		Format: anthropic.BetaJSONOutputFormatParam{Schema: &contact},
	},
})
```

Here `client` comes from `anthropic.NewClient()`.

## Consequences

The result arrives in a different place. TypeScript returns it on the response, while this Go call fills `contact`, so the code can discard the returned message and check `err` before using the struct. If the team later requires stable methods only, it will switch to `client.Messages.New` with a raw JSON schema.